# Code review: sandbox settings for a container build agent

A pull request adds this `sandbox` option to a `query()` call in a TypeScript Agent SDK project that developers run on macOS and Linux:

```typescript
sandbox: {
  enabled: true,
  autoAllowBashIfSandboxed: true,
  allowNestedUserNamespaces: true,
  excludedCommands: ["docker *"],
  network: {
    allowUnixSockets: ["/var/run/docker.sock"],
    allowAllUnixSockets: true
  }
}
```

**`allowUnixSockets`.** Please justify or remove this entry. The Docker socket effectively hands sandboxed processes full host system access through the Docker API, which bypasses sandbox isolation. Only strictly necessary sockets belong in the list. The field is also macOS only, and its default is an empty array.

**`allowAllUnixSockets`.** This is broader still. It opens every Unix socket, and on Linux it opens VM sockets (`AF_VSOCK`) as well. I'd return it to its default, `false`.

**`excludedCommands`.** The `docker *` entry already lists Docker commands as bypassing sandbox restrictions. Excluded commands run unsandboxed automatically, and the model isn't involved. Keep the list, which is empty by default, as short as the build permits.

**`autoAllowBashIfSandboxed`.** With `true`, Bash commands are auto-approved whenever the sandbox is enabled, which makes the socket grants above more important to get right. Writing the value out is sensible, since the `false` default requires Agent SDK v0.3.324 or later.

**`allowNestedUserNamespaces`.** This lets sandboxed commands on Linux and WSL2 create user namespaces, and it loosens Bash sandboxing. Name the tool that needs it, or drop the line so that the default of `false` applies. If it stays, record that it requires Claude Code v2.1.305 or later.